**`tools`, `allowedTools` and `disallowedTools`: two layers of tool access**

The Claude Agent SDK options `tools`, `allowedTools` and `disallowedTools` control tool access in two layers. Availability decides whether a tool appears in Claude's context. It is changed with `tools`, or by listing a bare built-in name such as `"Bash"` in `disallowedTools`. Permission decides whether Claude Code approves a call when Claude makes it. That layer is changed with `allowedTools`, or with a scoped `disallowedTools` rule such as `"Bash(rm *)"`.

```typescript
options: {
  tools: ["Read", "Grep"],                          // availability
  allowedTools: ["mcp__weather__get_temperature"]   // permission
}
```